**Q: I pasted our guidelines into the chat, so I'm guessing the Brand Voice plugin ignores my local settings file in that case?**

That guess is mistaken. The brand-voice-enforcement skill in Tribe AI's Brand Voice plugin reads enforcement settings from `.claude/brand-voice.local.md` even when the guidelines came from another source, such as a paste into the chat. Two settings apply. `strictness` takes one of three values: strict, balanced or flexible. `always-explain` controls whether brand choices are always explained, and when it is true the skill includes brand application notes with every response.